A podcast network's developer hopes to give Claude the repository behind its episode publishing tool. The request to add it returns `403`, and so does a follow-up attempt to add a plugin.

Both calls go to the Claude Tag API (beta, Claude Enterprise organizations only) and target a Claude Tag Bundle, which has repositories, plugins, credentials and domain entries. The code is `remote_sessions_not_enabled`, and its message fills the braces with whichever kind was requested:

```text
adding {repositories, Plugins, credentials, or domains} through the Claude Tag API is not enabled for this organization
```

These changes require an organization that is enabled to run Claude's sessions in the cloud. Without that, it can't add repositories or plugins, and it can't add or update credentials or domain entries either. The developer should ask the Anthropic account team what the organization can change.